**A failing check with a `passed` rating**

This abridged control from the Claude Compliance API security posture response is Off where On is recommended, yet it is rated `passed`:

```json
{
  "id": "directory_sync_enabled",
  "status": "failed_check_accepted_risk",
  "rating": "passed",
  "current_value": "Off",
  "desired_state": "On"
}
```

The automatic check fails, but an attestation in effect lifts the rating, and the full entry displays it in `attestation`. Were the check to pass on the accepted value, that field would be `null`, and the check's own status would appear with the same rating. The attestation value that behaves this way is Accepted risk.